A Python developer has built a news-digest agent on Playwright. Claude opens only approved publishers, but those pages load scripts and images from hosts that nobody approved, and she wants them stopped.

Her driver for the browser toolset, which is in beta in the Anthropic Python SDK, extends `BetaAbstractBrowserToolset20260801`. The toolset's URL policy looks only at `navigate` URLs, so the place to catch page-initiated requests is a Playwright request hook in the driver. She registers `context.route("**/*", self._guard)` on the browser context. The guard aborts a refused request with `"blockedbyclient"` and continues the others:

```python
class MyBrowser(BetaAbstractBrowserToolset20260801):
    ...

    # Registered with context.route("**/*", self._guard)
    def _guard(self, route):
        if not is_allowed(route.request.url):
            return route.abort("blockedbyclient")
        route.continue_()
```

Here `is_allowed` is her own function, the one that her URL policy already calls. This hook misses WebSocket handshakes, service-worker requests and redirect hops, which need separate handling.